Channel members can change the model Claude Tag uses without leaving Slack, in two ways. A request to Claude inside a thread switches the model for that thread. A request to make a model the default for the channel updates the channel's **Model** setting, the one that decides where new sessions start. If the default can't be changed this way, check the scope's **Channel member edits** setting, because the value **Block** prevents it.